An engineering manager has inherited a small design team after a reorganization. Before he recommends any Claude add-on to them, he wants a plain list of which parts of their job it claims to address, so that he can compare it with what fills their week.

The Design plugin in the Claude Marketplace names six areas of design work in its listing:

- critique
- design system management
- UX writing
- accessibility audits
- research synthesis
- dev handoff

The listing presents these as the workflows that the plugin is meant to accelerate. It gives example prompts for four of the six: critique, UX writing, accessibility audits and research synthesis. The manager can check his team's tasks against this list and then try one of those prompts, such as "Write microcopy for our checkout flow error states".